**One handler both renders text and accumulates the content block. After resuming, users see repeated paragraphs. Where should the dedupe go?**

Put it on the rendering side only. In a Resumable Messages stream (a beta feature of the Claude API), a delta can carry `replayed: true`. Your display should skip such a delta when that output has already been shown to the user.

The accumulation side must not filter anything. Build the block from every delta, including those marked `replayed: true`. In practice, split your handler's two jobs: always append the delta to the block, and render it unless it has `replayed: true` and its output is already on screen.